**Masked AWS creds, Claude Code sandbox. Streaming uploads die at the proxy. How do I let them reach AWS?**

Set `streaming` to `"passthrough"` under `sandbox.credentials.sigv4`, in user settings (`~/.claude/settings.json`) or managed settings:

```json
{
  "sandbox": {
    "credentials": {
      "sigv4": {
        "streaming": "passthrough"
      }
    }
  }
}
```

The sandbox proxy then forwards aws-chunked streaming uploads signed with the masked placeholder key instead of failing them. Don't expect the upload to succeed: the proxy can't re-sign this request form, so it arrives with the placeholder signature and your tool receives AWS's own rejection. Presigned URLs (`presigned`) and SigV4A signatures (`sigv4a`) aren't listed in this example, so they keep the default, `"deny"`.